# Troubleshooting: Claude Code ignores the organization's server-managed settings

**Symptom.** An admin configured server-managed settings for Claude Code in a claude.ai organization, but one developer's sessions don't follow them.

**Check 1: how the session authenticates.** Server-managed settings set up in a claude.ai Team or Enterprise organization never arrive in a session that authenticates with an Anthropic Console API key. If the developer uses a Console key, that explains the symptom, even when the person also belongs to the organization. Plan-based availability counts only for a claude.ai account sign-in, and it does not apply to Console API keys or cloud providers.

**Check 2: the plan.** When the developer does sign in through claude.ai, look at which plan the account is on. Of the five plans, only Team and Enterprise offer server-managed settings. Pro, Max and Ultra lack them, just as they lack SSO (single sign-on) and the analytics dashboard with contribution metrics.

**Related symptoms on the Anthropic Console.** The same authentication method explains several other reports:

- A feature that requires a Claude subscription is missing. None of those features are available through the Console.
- Fast mode doesn't work with Claude Opus 5. That combination requires provisioned access on the Console. Apart from it, the CLI capabilities that differ between providers are all present.
- Desktop isn't fully supported. Console support for it is partial and goes through Claude Desktop on 3P with the Claude API.

**If both checks pass and a different plan feature is absent.** Enterprise organizations that have the HIPAA configuration applied get some plan features switched off, so ask the admin whether that configuration is in place.